Response files are the one thing your team may write to a customer-owned bucket under Enterprise Frontier Safeguards (EFS), Anthropic's beta Zero Data Retention offering for Claude. That permission has a condition: the bucket must be one that receives Safety Cases, which people at your organization review. Write nothing else to the bucket, and leave the rest of its contents exactly as they are.